**Learning why a Zoom Component View connection closed**

To find out that a meeting connection has closed and for what reason, a Component View app on the Zoom Meeting SDK for Web tests `payload.state === 'Closed'` and then reads `payload.reason`. Both fields arrive in the payload passed to an event handler. The error-code reference of the Zoom plugin, in Anthropic's knowledge-work-plugins repository, attaches that handler with `client.on` to the event named `'connection-change'`.

```javascript
// Component View
client.on('connection-change', (payload) => {
  if (payload.state === 'Closed') {
    console.error('Connection closed:', payload.reason);
  }
});
```